`fallback_message` is an entry type in `response.usage.iterations` that signals a fallback model ran under the Claude API's server-side refusal fallback beta (the `fallbacks` parameter). It also covers sticky turns, which carry no `fallback` content block, so it is the signal to use instead of those blocks. The fallback model can itself refuse, so the check is paired with `stop_reason`. The serving model's name is in `response.model`, as this TypeScript SDK code shows:

```typescript
const fallbackRan = (response.usage.iterations ?? []).some(
  (entry) => entry.type === "fallback_message",
);
if (fallbackRan && response.stop_reason !== "refusal") {
  console.log(`Served by ${response.model}`);
}
```